**Q: Steps in Common Room's account plan command?**

A: The `generate-account-plan` command in the Common Room plugin, found in Anthropic's knowledge-work-plugins repository, sets out five steps for Claude in this order:

1. Full account research gathers a complete overview of the company.
2. Stakeholder mapping fetches the leading contacts and classifies their roles.
3. Engagement analysis looks at recent organization activity for trends.
4. Web search, marked as supplementary, looks for recent company news and can be skipped.
5. Synthesis combines all of the data into a structured account plan.

The first four steps collect and interpret information, and the fifth turns it into the finished plan.